The Claude Tag API (beta, for Claude Enterprise organizations only) gives a partial view of how Claude is configured in Slack. Its audit data has five gaps. Bundle targets cover only channels and workspaces. Bundles that Claude Tag manages are left out. Channels that aren't set up are missing from the lists, and so are Slack Enterprise Grid workspaces that aren't set up. Finally, a channel shared across Grid workspaces can behave differently from what the API returns. A Bundle here is a named set of access, such as connectors and repositories.